To print every thread of a Claude Managed Agents (beta) session with its status in Python, you need a label for each one. Use `agent.name`, except when `agent.type` equals `"advisor"`, in which case the type serves as the label. The threads themselves come from iterating over `client.beta.sessions.threads.list(session.id)`.

```python
for thread in client.beta.sessions.threads.list(session.id):
    agent = thread.agent
    label = agent.type if agent.type == "advisor" else agent.name
    print(f"[{label}] {thread.status}")
```